**`ctx`, `name`, `input`: which type goes on each argument of `execute` in a TypeScript browser driver?**

For the beta browser toolset in Anthropic's TypeScript SDK, `ctx` is a `BetaToolsetCallContext`, `name` is a `BetaBrowserMemberName`, and `input` is a `BetaBrowserMemberInput`. They live under two import paths, with the context type in the toolset helpers and the two member types in the beta resources:

```typescript
import type { BetaToolsetCallContext } from "@anthropic-ai/sdk/helpers/beta/toolsets";
import type {
  BetaBrowserMemberInput,
  BetaBrowserMemberName
} from "@anthropic-ai/sdk/resources/beta";
```

Declare the method as `protected override async execute`. Once it exists, the SDK offers Claude every member (browser action) that's on by default, so use `configs` to disable those your driver can't serve.